Twenty minutes of careful evidence gathering is the habit of one engineer at a car-rental platform. Tonight a private key may have leaked from the stack behind the MCP tunnel in Claude Enterprise that reaches the fleet database, and the stack has two installs.

The compromise response allows far less time: 1 minute at most for saving logs. The first install's logs go to `~/tunnel-logs.txt`, and each further install or project gets another file name, for example `~/tunnel-logs-2.txt`.

The files can hold sensitive data, so each one is copied to a safe system. That copy must not hold up the next step, which is stopping the stack as soon as the Owner has archived the tunnel. If the Owner's message arrives before the copy is done, the engineer stops the stack and copies the files right afterward.